**Giving one RBAC group its Claude Code managed settings**

Assigning Claude Code managed settings to one RBAC (role-based access control) group means a POST to /v1/organizations/claude_code/managed_settings/rbac_groups/{rbac_group_id}, which answers with a `BetaClaudeCodeRBACGroupManagedSettings` object. A developer using the Anthropic TypeScript SDK might look for `rbacGroups.create` or `rbacGroups.update`, but neither exists. The beta method that does this work is named `set`, on `client.beta.organization.claudeCode.managedSettings.rbacGroups`, and the group ID is its first argument.

```typescript
const { rbacGroups } = client.beta.organization.claudeCode.managedSettings;

await rbacGroups.set(rbacGroupID, { ...params });
```